A conclusion on a compliance review case (messages that Anthropic flagged for review) can be sent with AWS credentials: an access key ID, a secret access key and a session token, together with a region and a workspace ID.

```bash
curl https://aws-external-anthropic.$AWS_REGION.api.aws/v1/compliance/review/cases/$CASE_ID/respond \
    -H 'Content-Type: application/json' \
    -H 'anthropic-version: 2026-10-21' \
    --aws-sigv4 "aws:amz:$AWS_REGION:aws-external-anthropic" \
    --user "$AWS_ACCESS_KEY_ID:$AWS_SECRET_ACCESS_KEY" \
    -H "x-amz-security-token: $AWS_SESSION_TOKEN" \
    -H "anthropic-workspace-id: $ANTHROPIC_AWS_WORKSPACE_ID" \
    -d '{"determination": "no_violation"}'
```

The region appears in both the URL and the `--aws-sigv4` string. This is the curl form of the beta Respond to Review Case endpoint on Claude Platform on AWS.